Kenji tests an agent for a game studio, and his own trial runs are buried among sessions that teammates started. He has been putting his initials in titles to find them again. The List Sessions endpoint for Claude Managed Agents on Amazon Bedrock (beta) already tracks this. Passing the query parameter `created_by_me` as true returns only the sessions that the caller created:

```
GET /anthropic/v1/sessions?created_by_me=true
```

The parameter defaults to false, so omitting it applies no such restriction. When Kenji prefers the unfiltered list with his own rows highlighted, he can read the `created_by_me` boolean on each returned session. That field is true when the caller making the list request created the session, and false otherwise.